A crop-monitoring startup wants its next automatic Google Kubernetes Engine (GKE) upgrade to pass without field-report agents losing their sandboxes. It has switched its self-hosted Claude Managed Agents charts to the Agent Sandbox add-on's `v1beta1` API and re-stored every object, but this check still lists `v1alpha1`:

```bash
kubectl get crd sandboxes.agents.x-k8s.io -o jsonpath='{.status.storedVersions}'
```

Later GKE versions refuse new sandboxes until `v1beta1` is recorded as the only stored version on four custom resource definitions (CRDs). The team patches them once for the cluster:

```bash
for crd in sandboxes.agents.x-k8s.io sandboxclaims.extensions.agents.x-k8s.io \
  sandboxtemplates.extensions.agents.x-k8s.io \
  sandboxwarmpools.extensions.agents.x-k8s.io; do
  kubectl patch crd "$crd" --subresource=status \
    --type=merge -p '{"status":{"storedVersions":["v1beta1"]}}'
done
```

The patches must run only after every object is stored as `v1beta1`. Kubernetes doesn't verify that, and an overlooked object becomes unreadable and undeletable once `v1alpha1` is gone.